**Buyer-facing and supplier-facing output compared**

The supplier-quote-request skill in the Claude for Manufacturing plugin produces material for two audiences once bids come back. It keeps them apart.

| | For the buyer | For a supplier |
|---|---|---|
| What it is | Bid summary table and bid comparison | Restatement request for an off-format bid |
| Scope | All bids | Nothing about other bids |
| Where it appears | The reply and saved files | Between `=== SUPPLIER EMAIL — SENDABLE — <supplier> ===` (or `HELD`) and `=== END ===` |

**What the buyer sees.** Every ingested record appears in the reply as a summary table listing supplier, source file, break prices as quoted and `fields_missing`, and the full record is also saved. The reasoning is that a record found only in a file nobody opened has not been shown, while raw YAML is shown but not read. In the step 12 comparison, code computes every figure over the bid records and prints it from the result, with a figures block per `shared/computed-figures.md`. No price is retyped from a PDF. Bids in different or unstated currencies are neither converted nor ranked against each other. A missing tooling price reads *not stated* rather than $0, and a missing lead time does not count as the fastest. Beneath the tables come the suppliers who have not responded, with days past due, and each off-format bid with its `fields_missing`.

**What a supplier sees.** A bid is off-format when a mandated field is missing or in another shape. Claude drafts a request that names the missing fields and asks for the package's format, and the buyer sends it. The restated bid gets a new `bid_ref` that `supersedes` the earlier one.

The comparison is internal and never goes inside any SENDABLE block.